**Am I right that markdown and images only work if I send Zoom chat messages as a bot?**

No. The feature comparison in the Zoom Plugin's API Selection Guide, from Anthropic's knowledge-work-plugins repository, marks plain text messages and markdown as supported by both the Zoom Team Chat API (which posts as a user) and the Zoom Chatbot API (which posts as a bot). Images are supported by both as well, though at different levels: the guide rates image support as basic in the Team Chat API and rich in the Chatbot API. So a markdown message with a simple image does not by itself require a bot.